An internal hostname in `issuer_url` is acceptable for Claude API federation as long as Anthropic only compares the value as a string, which is what happens with the `explicit_url` and `inline` JWKS sources. Anything Anthropic does fetch, such as the JWKS endpoint given under `explicit_url`, has to be `https`, on port 443, at a public DNS hostname resolving to public IP addresses, and never an IP literal. These are the issuer and JWKS URL constraints of Workload Identity Federation.